A developer who wants to learn how to set permissions for Claude Code should look at code.claude.com, according to Anthropic's guide on CLAUDE.md files published November 25, 2025. After covering how to document custom tools and MCP (Model Context Protocol) servers in CLAUDE.md, that guide refers readers with permission questions to the `settings.json` documentation on that site.